**Choosing a limit that users can't lift in Claude Desktop SSH sessions**

When a restriction on a remote machine must hold even against the person logged in, set it up with that machine's own accounts and permissions. A plugin hook defined in Claude Code managed settings doesn't give that guarantee for Claude Desktop SSH sessions, however carefully its scripts are installed. Because it executes under the login of each user, the user can work around it, and Claude can too if it may modify the user's files.